A product manager for an online pet-supply shop wants customers to reach the help chat with as little hassle as possible. Her developers say that Zoom Virtual Agent can launch chat on the web in two ways, and they ask her which one to pick. The two options are a campaign embed and an entry ID.

The `virtual-agent/web` skill, part of the partner-built Zoom plugin in Anthropic's knowledge-work-plugins repository, gives a conditional answer among its hard guardrails: "Prefer campaign embed over entry ID when minimizing user friction is a priority." Low friction is her stated priority, so the campaign embed is the choice for this shop. The preference is tied to that condition, and the skill still covers chat launch by entry ID. Her developers can find both approaches in the linked file `examples/campaign-and-entry-patterns.md`.